UGC Video Ads Skills - Automations.app is a plugin listed in the Claude marketplace on claude.com. Its listing describes it as a set of 17 practical skills for authentic user-generated content (UGC) video ads. The plugin is instruction-only: it has no built-in publishing, no built-in recording and no built-in media generation.